Lena's platform team has already settled on how it runs agents, and its choice is Claude Managed Agents. A colleague sends her a code review notebook, but it is written for the Claude Agent SDK, and she wonders whether she must translate the whole design herself.

She does not need to. The notebook she received is the `pr_review_crew` recipe in Claude Cookbooks, titled "Unblocking code review with the Claude Agent SDK". A second recipe, "Unblocking Code Review with Claude Managed Agents", builds the same steps on Managed Agents.

Those steps are find, prove and patch: one agent finds bugs in a pull request, a fresh one proves each bug with a failing test, and a patcher fixes each proven bug. Lena can go to the Managed Agents recipe for the version that fits her team, while SDK users follow `pr_review_crew.ipynb`.